# Terminal session: preparing an MCP tunnel install with a setup token

Tomás is deploying a Claude Enterprise MCP tunnel with Helm. He chose the setup token option, in which the stack's setup component creates the certificate authority (CA) and the server certificate and adds the CA through the tunnel certificate API, which is in beta. An Owner has given him the token.

His `values.yaml` keeps this block:

```yaml
certificates:
  setupTokenSecret: tunnel-setup
```

Had he chosen his own certificates, he would have replaced the whole block with `caSecret: tunnel-ca` for his own CA, or with `serverCertSecret: tunnel-tls` for his own server certificate.

In bash, with the `mcp-tunnel` namespace already created, he runs:

```bash
kubectl -n mcp-tunnel delete secret tunnel-setup --ignore-not-found
(
  printf 'Setup token: '; read -rs TOKEN; echo
  [ -n "$TOKEN" ] && printf %s "$TOKEN" |
    kubectl -n mcp-tunnel create secret generic tunnel-setup \
      --from-file=setup-token=/dev/stdin
)
```

On the first try he presses Enter before pasting. The `[ -n "$TOKEN" ]` test fails on the empty value, so no token is piped, and the confirmation line doesn't appear. He runs both commands again, pastes the token, and sees:

```
secret/tunnel-setup created
```

Before installing, Tomás asks who can read Secrets in the namespace. The install runs the setup component first, and that component stores its CA and the server certificate in a Secret named `mcp-tunnel`. Everyone with read access to the namespace's Secrets can therefore read the CA key, which would be equally true under the "Your own CA" option.